**Testing, cleaning up and removing the daily-brief agent**

Test runs of Anthropic's daily-brief quickstart (Claude Managed Agents, repository anthropics/claude-quickstarts) write to the agent's state memory store, and the first real run should begin from an empty one, which is the job of `scripts/reset-state.sh`. Triggering an immediate run and seeing its outcome and cost is handled by `scripts/run.sh`. Getting a local `preferences.md` into the preferences store takes `scripts/seed-preferences.sh`. When the quickstart is no longer wanted, deleting all six resources made during setup is done with `scripts/teardown.sh`.